**Decision guide for admins: rolling out Claude Design after the June 17, 2026 update**

Someone who manages Claude for an organization has three matters to consider about Claude Design, based on Anthropic's changelog entry of June 17, 2026.

**Does anyone need to turn it on?** The answer depends on the plan. On that date Claude Design was a beta feature available on paid plans, with these defaults:

| Plan | Default as of June 17, 2026 |
|---|---|
| Pro | On |
| Max | On |
| Ultra | On |
| Team | On |
| Enterprise | Off until an admin turns it on |

Enterprise was the only plan in the list where an admin had to act before people could use Claude Design.

**Should everyone work from one design system?** A design system gets into Claude Design through the `/design-sync` command, which pulls it in. For larger teams, the update added a new admin role with two powers. It can approve a single standard design system, and it can lock down edits. A team that wants one standard for all its members can use this role to set it.

**What happens to usage limits?** Since the update, Claude Design shares usage limits with everything else a user does in Claude. An admin who enables it should tell users that their design work draws on the same limits as the rest of their Claude work.